Two people at a software company hit similar walls. Mei, a partnerships manager, needs to submit the company's listing and can't find the page for it. Dan, who holds the built-in Admin role, can't open the settings for meetings in Claude.

On the Claude Enterprise plan, these Organization settings pages require different permissions. The Directory page needs Directory management (Manage), an admin permission for submitting and managing directory listings, so Mei's custom role should have it set to "Can manage" on the Permissions tab.

The Claude Meetings (beta) page needs Owner access (Manage), and the built-in Admin role can't open it. Owner access is a beta permission that gives a custom role all of an Owner's admin permissions. Dan would need to be in a group assigned to a custom role with Owner access turned on, with his own role set to "Custom."